Bidding in an online antiques auction closes in seconds, and the assistant that answers questions about lots often replies after the hammer falls. The developer uses the first-party Claude API and is weighing three Opus models for speed.

Fast mode is the relevant feature, and its terms differ by model:

- **Claude Opus 5.5:** priced at $8 / $40, with no beta flag needed.
- **Claude Opus 5:** priced at $10 / $50. It is a research preview on the first-party Claude API, and Messages API requests need the beta `fast-mode-2026-02-01`.
- **Claude Opus 5.6:** no fast mode, unless the Fast Mode docs page lists it.

For the auction assistant, Claude Opus 5.5 has the lower fast mode price of the two and avoids the beta flag. Choosing Claude Opus 5.6 first requires a look at the Fast Mode page.